Lena, a commodity buyer, opens a fresh chat a week after mailing her quote requests. No project is attached, and she needs to see who has answered.

Step 10 of the Claude for Manufacturing supplier-quote-request skill, tracking responses, keeps its state between runs in the `## Sourcing events` block on the Open work page. A new chat with no project finds the event's whole history there: who was asked, when Lena said it was sent, who responded, who was chased, and the decision.

She is not asked to approve these updates, because the block is written without a gate. The plugin's `onboarding` skill uses a two-turn approval, but this block skips it, as the `## Dashboards` line does. The reason is that it is the buyer's own working record, not plant configuration.